**Q: Trailing multiples are enough for the comps table in the S&P Global IB/M&A tear sheet, right?**

A: Not if forward figures exist. The Investment Banking / M&A reference of S&P Global's tear-sheet skill (in the anthropics/financial-services repository) says "Forward multiples are mandatory when available." Whenever the data tools return NTM multiples, meaning forward multiples on the next twelve months, the Trading Comps table has to include them. The reference describes a table with only trailing multiples, when forward data exists, as a significant gap. The reason it gives is that bankers price deals on forward earnings. The requirement is conditional on the tools actually returning NTM figures.